**When Claude gets a rejection message in place of a tool result**

Normally the Claude Agent SDK runs each tool that Claude requests and feeds the result back for the next decision. That path can be cut short, so that the requested tool never executes and what reaches Claude is a message rejecting the call. The cause is a hook, a callback in your application that fires at a set point of the agent loop. Specifically, it is a `PreToolUse` hook that turned the call down, in either the Python or the TypeScript SDK.